When `503` answers a Claude Tag API request that added many plugins to a Claude Tag Bundle, break the work into several requests. Remember that each request replaces the Bundle's plugin list. Every one must therefore contain the current list plus a few more plugins, not just the newcomers. Read the list before you begin, because the failed change might have been stored. The Claude Tag API is in beta and available to Claude Enterprise organizations only.